`Results` is a name that does not exist on `client.Messages.Batches` in the Anthropic C# SDK. For the Claude Message Batches API, the method that delivers a batch's output is called `ResultsStreaming`. It takes the batch's ID, and the caller consumes what it yields with `await foreach`, one result item per pass through the loop.

```csharp
await foreach (var item in client.Messages.Batches.ResultsStreaming(batch.ID))
{
    Console.WriteLine(item.CustomID);
}
```

Here `client` is an `AnthropicClient` and `batch` is a batch object whose processing has ended.